An engineer at an events agency notices that one report page calls Zoom several times, once per kind of record, and throws away most of each response.

The GraphQL reference in the partner-built Zoom plugin (in Anthropic's knowledge-work-plugins repository) describes this pattern in its comparison of Zoom's two APIs. The REST API has 600+ endpoints, each returning fixed data. Gathering multiple resources takes multiple requests, and over-fetching, meaning receiving more data than the client needs, is common.

The Zoom GraphQL API, which is in beta, differs on each point according to the reference. It has a single endpoint, the client specifies the exact fields it wants, multiple resources come back in a single request, and over-fetching is eliminated. The engineer can rewrite the report as one query that names only the displayed fields, provided the data is available, since not all REST endpoints are in GraphQL yet.